**How do you decide between `auto`, `any` and `tool` when switching off parallel calls?**

I've shipped several Claude API integrations, but I've never had a clear rule for this.

**Answer:** Ask whether a text-only reply is acceptable. If it is, use `tool_choice` type `auto` with `disable_parallel_tool_use: true`, and Claude makes at most one call per response. If a call has to happen, use type `any` or `tool` with the same flag, and Claude makes exactly one.

```json
{"type": "auto", "disable_parallel_tool_use": true}
```

```json
{"type": "any", "disable_parallel_tool_use": true}
```

The model can settle the question for you. `any` and `tool` depend on forced tool use, and models without it return a 400 error for those types. On those models, fall back to `auto` and accept "at most one".